**Q: My understanding is that the ACoS/ROAS skill in Amazon Ads Optimizer – Automations.app bases its numbers on mature attributed sales. Correct?**

Correct. The Claude marketplace listing for Amazon Ads Optimizer – Automations.app describes the `amazon-ads-acos-roas` skill this way: "Calculate and explain Amazon Ads ACoS, ROAS and contribution-based targets using mature attributed sales."

Three things are in scope, then: the ACoS metric, the ROAS metric and contribution-based targets. The skill both computes these figures and explains them, and mature attributed sales are the stated basis for that work. It is one of the plugin's 12 Amazon Ads skills.